Priya, a developer at a travel startup, watches her team's Claude bill and has been estimating it by counting messages. The estimates keep missing, and she also cannot predict when a rate limit will kick in.

Her unit is wrong. Claude usage is measured in tokens, and tokens are the unit of measurement both for a usage bill and for the point at which a rate limit applies. Claude Academy covers this in "Tokens: why some inputs cost more than others". It teaches what a token is, how to predict how many tokens a piece of text will use, and how tokens encode meaning. Priya can find it in the AI Fluency collection under "Understand how AI behaves", alongside a related item, "How context affects Claude's performance and cost".